**`"eu"` and `"us"`: what each value selects and what it costs**

`"eu"` and `"us"` are the two multi-region values on Claude Models on Google Cloud (Google managed). With `"eu"`, requests go to any region in the European Union through `aiplatform.eu.rep.googleapis.com`. With `"us"`, they go to any region in the United States through `aiplatform.us.rep.googleapis.com`. Either value provides data residency within a broad geography along with higher availability than a single region. Expect a price 10 percent above the global endpoint when the model is Claude 4.5 or later.